**The pass-back rule for Claude Fable 5.2 `thinking` blocks**

The rule for `thinking` blocks in a Messages API conversation with Claude Fable 5.2 has three parts:

- **Which blocks:** all of them, empty ones included.
- **In what form and when:** unchanged, on every turn.
- **During tool use:** returned in the request that delivers the tool results.

An empty block gets no special treatment. It is sent back exactly like a block that contains text.